**Requester's identity can't be verified. What does `/privacy-legal:dsar-response` do?**

This skill, from Anthropic's claude-for-legal repository, has Claude draft a reply for human review:

```markdown
We were unable to verify that this request came from the individual whose data
is at issue. To proceed, please [verification step]. We cannot provide personal
data in response to a request we cannot verify.
```

The skill says this "arguably" pauses the clock on the Data Subject Access Request, but that you should ask for verification within a few days, not on day 29. Its clock-start rule is stricter still: the response clock starts on receipt, not on completed verification, unless the applicable regime says otherwise.